**Received two Claude gifts at once?**

Suppose two relatives each gave the same person a Claude plan. The recipient cannot claim both in one go, nor pile one redemption on top of the other. This follows from a rule of Claude gift subscriptions: redeeming multiple gifts at one time is not allowed, and stacking redemptions is not allowed either.